Mental division can spoil an otherwise computed result, as when a summary states 3.1× the control limit and the true quotient is 2.36. Skills in the Claude for Manufacturing plugin are therefore told to produce a ratio in the very computation that produced its parts. Working out a control limit in code and then dividing by it without code is the case that the plugin singles out as not allowed. This is the second of three conditions in the computed-figures rule that Anthropic publishes in `computed-figures.md`.